The federation issuer for AWS STS is the Anthropic resource that registers an AWS account's STS issuer URL for Claude API Workload Identity Federation (WIF). It uses JWKS discovery mode, since that URL exposes a public JWKS (JSON Web Key Set) endpoint. The values apply both in the Claude Console wizard and in the Admin API:

```json
{
  "name": "aws-sts",
  "issuer_url": "https://<uuid>.tokens.sts.global.api.aws",
  "jwks": { "type": "discovery" }
}
```